The Zoom Plugin is a partner-built Claude plugin kept in the anthropics/knowledge-work-plugins GitHub repository. Among its files is a Zoom Phone troubleshooting guide at `skills/phone/troubleshooting/common-issues.md`. That guide addresses five common problems: Smart Embed event listeners that receive nothing, API calls that fail with 401 or 403 even though OAuth works, data fields that go missing after migration, URI launches that behave inconsistently, and call handling API patches that fail. Each problem comes with a short list of checks.